Step 2 of the competitive-analysis skill in Anthropic's anthropics/financial-services repository is called industry economics, and its job is to map how value flows. The approach depends on how the industry is structured. A vertically structured industry is shown through its value chain layers and the typical margin at each. A platform or network industry is shown through its ecosystem participants and the value flows between them. A fragmented industry is shown through consolidation dynamics and margin differences by scale.